To save budget, a startup founder plans to run each test task only twice before deciding whether a redesign of his support agent is worth keeping. The as-tool example run in anthropics/single-agent-loop-kit tried that amount on 2026-10-09, with two reps (repetitions) of each of seventeen tasks for the baseline and for v1, the variant with `diagnostics` called as a tool.

Its README states the outcome directly: "Two reps was too thin to decide on." Reaching a decision took 16 more conversations, four extra reps of tasks t01 and t10 on each variant. That brought those two tasks to six reps, and the README notes that six reps is still a small number. The founder should expect that two reps may need follow-up runs before a keep-or-revert call.